Tomás administers laptops for a finance bureau whose director wants staff to have Chat in Claude Desktop but not the agentic workspace for now. His first idea is to switch that workspace off in the profile that his management system pushes to each device.

With Claude for Government, the device profile is the wrong place for this. Keys that turn Chat, Cowork (the agentic workspace), Code, or Advanced file analysis on or off should be left unset. Examples are `desktopHome`, `coworkTabEnabled`, and `chatAdvancedFileAnalysisEnabled`. Claude Desktop follows **Product availability** on the Config page of the Claude for Government portal instead.

The change that the director wants is therefore made under Product availability. That setting is part of the configuration that the app downloads for each user after sign-in, and Tomás's profile keeps only the connection keys.